**Claude Science: naming, reviewer and delegation tracks in the session list**

Claude Science, the desktop app that runs on a user's machine, can contribute separate entries to the Compliance API local session list (Claude Enterprise) for its own background work. Naming the conversation is one such job. On newer app versions, the reviewer and delegation tracks are included as well. Older app versions place some of this work inside the conversation's own transcript as extra messages. Both forms are expected.